**Decision guide: does a task fit Does It Make Sense?**

Does It Make Sense? is an Anthropic verified plugin that Lex from SigmaStudioz made and that appears in the Claude marketplace. The questions below compare a task with what the plugin's marketplace listing says it does.

*Is there already a build?* According to the listing, the plugin explains an existing build, so its stated starting point is something that has been built.

*Is the question about how behavior relates to purpose?* The listing says that the plugin traces actual behavior back to the end goal. A person who wants to see how a build's real behavior connects to what it is meant to achieve is asking for this kind of tracing.

*Should suggestions rest on evidence?* The refinements that Does It Make Sense? recommends are described in the listing as "evidence-backed".

*Should suggestions respect a boundary?* The same listing says that those refinements are recommended "within scope".

A task that gets a yes to all four questions matches the description under which Lex from SigmaStudioz's plugin is listed in the Claude marketplace.